In Claude for Manufacturing onboarding, a file dragged into the conversation is a valid first-run source. The `onboarding` skill has Claude confirm it the same way as any export, one file at a time, and record its cadence as "manual, not scheduled". Claude then explains the limit in one line: the morning pulse runs on its own overnight, so it needs the file landing on a schedule or a live connector.